The transfer-versus-reorder rules in StockPilot's reorder-policy skill, part of Anthropic's `anthropics/cwc-workshops` repository, name three cases for ordering from a supplier rather than moving stock between warehouses: no warehouse has surplus, the quantity is large, or supplier lead time is comparable to transfer lead time anyway. For a shortage that is both urgent and large, the skill says to do both, transferring a bridge quantity now and placing a purchase order for the remainder. Claude must state which path it chose and why.